**Q: Anyone have a sample client metadata JSON for a native MCP client with no secret?**

This is a Client ID Metadata Document (CIMD) for that case. In Model Context Protocol (MCP) authorization, you host it at the HTTPS URL that serves as your client ID:

```json
{
  "client_id": "https://app.example.com/oauth/client-metadata.json",
  "client_name": "Example MCP Client",
  "redirect_uris": ["http://127.0.0.1:8090/callback"],
  "application_type": "native",
  "grant_types": ["authorization_code", "refresh_token"],
  "response_types": ["code"],
  "token_endpoint_auth_method": "none"
}
```

The `"token_endpoint_auth_method": "none"` entry fits a client without a secret, and `application_type` is `native`. The minimum required fields are `client_id`, `client_name` and `redirect_uris`. When you adapt the sample, make `client_id` match the document's URL exactly, and use an `https` URL that contains a path.